**Files of Claude Code's `telemetry` mod**

Two files define Claude Code's `telemetry` mod:

```
hooks/register.ts
types/index.d.ts
```

`hooks/register.ts` is the hooks module, where the mod's behaviour lives. `types/index.d.ts` is the contract of the `$.telemetry` noun, its one declaration. Three parties read that declaration: this mod's own hooks, another mod that calls the noun, and a test that answers it.